**Q: Can I mark up a web page to show Claude what's wrong? I assumed the Browser pane in Code could only do that for my own app, if at all.**

External sites work too. Claude Desktop v1.25927.0, dated 2026-08-04, added capture and annotation for whatever page the Browser pane in Code is showing, and the release explicitly included external sites. You capture the page, mark up what you see, and attach the resulting image to chat. For example, you could capture a page whose layout you want to discuss, mark the area in question, and send the image along with your request so Claude sees the same thing you do.